Invocation metrics frames, named `amazon-bedrock-invocationMetrics`, drop out of Bedrock streams on the `anthropic` Python SDK 1.x. The cause is a general rule and not special handling of that frame: when streaming from Bedrock, the SDK now skips event types that it does not know, where 0.x yielded them to the caller. No other affected event is known.